The `ai-governance-legal` plugin in Anthropic's claude-for-legal repository treats builder obligations and deployer obligations separately. Its setup interview asks whether the team is an AI builder, an AI deployer, or both. For a team that is both, the plugin's skills ask which role it is acting in for each task, or in the README's words, "which hat you're wearing".